An analyst launches an hour-long report on the wrong spreadsheet and hits Stop. The developer of her MCP client, Farah, holds two identifiers, one for the request and one for the background job, and has to decide which one the stop message should carry.

Under the Model Context Protocol proposal SEP-1686 (created 2025-10-20), the answer is the request's. The `notifications/cancelled` notification targets the original request ID, and it causes the task associated with that request to move to `cancelled` status. Farah's client therefore sends `notifications/cancelled` for the original request ID, not for the task ID it generated. This keeps request cancellation separate from task lifecycle management.

SEP-1686 is preserved as a historical record of the experimental tasks feature shipped in the `2025-11-25` specification. Changes made after finalization are not reflected in it, so Farah should confirm requirements against the current specification.